Only three signature algorithms are acceptable for session tokens from Claude Code self-hosted environments (public beta, Team and Enterprise plans): ES256, which is ECDSA on P-256 with SHA-256, plus ES384 and ES512. With Python's PyJWT, the matching key is selected and the allowlist enforced like this:

```python
signing_key = jwks.get_signing_key_from_jwt(token)
payload = jwt.decode(
    token,
    signing_key.key,
    algorithms=["ES256", "ES384", "ES512"],
    issuer="ccr",
    audience=EXPECTED_POOL_ID,
)
```

Here `jwks` is a `PyJWKClient` for Anthropic's key set, `token` is the JWT with its `sk-ant-cc-` prefix removed, and `EXPECTED_POOL_ID` is your environment ID. The header fields involved are `alg` for the algorithm and `kid` for the signing key.